Claude's browser use tool requires stopping at a turn's first failed call, so a loop written without the tool runner needs a way to notice the failure. With the beta browser toolset in the TypeScript or Python SDK, the signal sits on the result that you get from answering the call: its `is_error` field. In TypeScript, with `browser` as the toolset and `call` as the `tool_use` block:

```typescript
let failed = false;
const result = await browser.toolResult(call);
failed = result.is_error === true;
```

The Python counterpart calls `browser.tool_result(call)` and sets `failed = bool(result.get("is_error"))`.